A quick check tells a developer what to do next on a Claude project. Is success for the use case clearly defined? Can results be tested empirically against that definition? Does a draft prompt exist? A "no" to any of these questions means the next task is to supply the missing piece, and that time is spent up front. Only when the criteria, the tests and the draft are all established does prompt engineering begin.